A data scientist at an agricultural lab linked her Wiley account to Claude yesterday, signed in to Claude Code with the same Claude account, and restarted it. Now she can't tell whether the journal search actually carried over to her terminal.

Claude Code has a direct check for the Scholar Gateway connector, Wiley's beta integration that searches peer-reviewed Wiley literature. She runs:

```
/mcp
```

In the list that appears, she looks at the claude.ai section and checks for Scholar Gateway there. Its absence at first glance does not mean the setup failed. If the connector isn't shown, she selects "Show unused connectors" at the end of the claude.ai section. The check assumes the earlier steps are done: Scholar Gateway connected in Claude, the same account signed in (`/login` switches accounts), and Claude Code restarted.